Agentic coding tools understand an entire project, plan implementation approaches, and execute complete workflows autonomously, according to the FAQ in Anthropic's article "What are the key benefits of transitioning to agentic coding for software development?" They deliver tested, integrated features that follow the project's established patterns. The FAQ contrasts them with traditional AI coding tools, which suggest individual functions or code snippets based on immediate context and leave the developer to handle integration, testing, and adherence to project conventions.